**How entries are sorted in `log_keys`**

The `log_keys` array, part of the `GET /v1/compliance/transparency_log/keys` response for the Access Transparency transparency log (beta, Compliance API), is sorted on two levels. ECDSA keys come at the front, ahead of keys of other algorithms. For any one algorithm, the leading key is the one that signs new checkpoints, which are the log's signed statements of size and root hash. The remaining keys of that algorithm follow from newest to oldest. The array always has at least one entry.